**Durable sessions, autoscaling and multi-region routing are left to the deployer**

Session history that survives a recycled pod, a gateway that scales automatically, and routing across several regions are three capabilities a team would have to supply itself when adopting Anthropic's pod-per-session example for the Claude Agent SDK. For durable storage its README names two options: mounting a PersistentVolumeClaim at `/data`, or mirroring `/data` to external storage with the SDK's `SessionStore`. All three gaps are listed under "What this doesn't give you" in the README of the Kubernetes hosting tier in claude-cookbooks.